**How fast can I send invites through the Admin API?**

*We're onboarding about 1,000 people to Claude Enterprise. I read the Admin API allows 100 requests a minute. Does each endpoint get its own 100, and do invites count?*

The 100 requests per minute are a single allowance for each organization, shared across the Admin API endpoints, so member reads and group updates draw on the same total. Invite creation is the exception: it falls under a separate limit of 1,200 requests per hour instead. Your 1,000 invites fit within that hourly limit, provided little else in the organization is creating invites at the time. Going over either limit returns 429 Too Many Requests.